**Q: Anthropic's knowledge-work-plugins repo has a partner-built Zoom plugin, and its contact-center skill folder contains a RUNBOOK.md. Does the skill need that file to work, or is it optional?**

It's optional. The file `skills/contact-center/RUNBOOK.md`, titled the Contact Center 5-Minute Preflight Runbook, describes itself as a recommended operational convention rather than a required skill file. The entrypoint of the skill is `SKILL.md`.

The runbook's job is triage. It is meant to be used before deep debugging, so that the most common Zoom Contact Center integration failures are caught quickly. Its checks cover the integration path, credentials, lifecycle order, context switching, cleanup and SDK version drift, followed by quick probes and a short decision tree.